Round three of a chess tournament never got its pairings. The organizer's assistant had Claude request a pairing script, the script asked "Overwrite existing file?", and the application sat waiting for an hour.

The cause lies in how a persistent session works with the Claude API's bash tool (`bash_20250124`). The application keeps one bash process alive across commands. A pipe to a live process never reports end-of-file, so the session prints a unique sentinel line after each command to mark where its output ends. A command that never completes, such as one waiting for input, keeps that line from ever arriving, and the session is blocked forever.

The remedy is a deadline on every command, including ones that look quick. Commands that wait for input on stdin can't run in the session at all. Once a deadline passes, the application stops the shell and everything the command started, then restarts the session.